An operations manager at a consulting group saves security reports for several Claude organizations into one shared folder. Weeks later she opens a saved file and cannot remember which organization it covers or when its results were produced.

Both answers are inside the file if it holds the `SecurityPostureRetrieveResponse` from the Claude Compliance API, the object returned by `GET /v1/compliance/organizations/{organization_id}/security_posture`. The field `organization_id` is a string holding the organization's UUID, which tells her whose controls she is looking at. The field `evaluated_at` is a string in date-time format, and it gives the time at which every control was evaluated.

That single timestamp applies to all of the controls, since the object describes their results at one moment. She can label and sort her saved files by the pair of `organization_id` and `evaluated_at`.